A data-engineering team is tired of maintaining its own agent loop for a bot that migrates database schemas, and would like Anthropic to host the runs. Its workspace is set up so that Anthropic doesn't retain prompts and responses, and the team assumes hosted runs will inherit that.

They won't. The hosted service is Claude Managed Agents, and the workspace setup is Enterprise Frontier Safeguards (EFS), which is in beta and provides Zero Data Retention (ZDR) with customer-owned storage. Support between them is partial. Sessions can run in some workspaces that use EFS, so the team must first check whether its workspace is one of them.

Where sessions do run, they aren't eligible for ZDR. Anthropic stores each session's data, prompts and responses included, and EFS doesn't cover that data. Ordinary Messages API requests in the same workspace remain covered by EFS.